**Finding out who said yes**

Olga, a team lead at an architecture firm, notices that a colleague was granted more Claude spending room and wants to know whether a person or the firm's automation did it.

In the Claude API's beta organization endpoints, including Approve Spend Limit Increase Request, the request object has a `resolved_by` field showing who approved or denied it. It can be null, or one of two kinds of actor. One is a user within the organization. The other is a scoped Admin API key acting on behalf of the organization. For a user, `name` and `email_address` are null when the underlying account is unavailable or has been deleted. A missing name therefore doesn't prove deletion: `deleted` is true only for deleted accounts, so Olga checks that flag before labeling the approver as gone.